After Claude has found a past conversation, the user may want to open it directly. In a chat or task running on the user's computer, asking Claude for a link to that chat does this, and selecting the link brings the earlier chat up. This ability to link to earlier chats depends on the organization deploying Claude Desktop with its own model provider.